# Subscription lifecycle in the MCP Events extension

Some upstream systems must be configured separately for each subscription. A request such as "watch this Slack channel" works only if the server learns when the subscription starts and when it ends. The non-normative server SDK guidance in SEP-3415 (Events Extension for the Model Context Protocol, created 2026-10-05) answers this with two lifecycle hooks, shown in its example Python SDK:

```python
@server.on_subscribe("slack.message")
async def on_subscribe(context, arguments, subscription_id):
    await slack.join_channel(arguments["channel"])

@server.on_unsubscribe("slack.message")
async def on_unsubscribe(context, arguments, subscription_id):
    await slack.leave_channel(arguments["channel"])
```

The first hook sets up the upstream listener and the second tears it down. Because the SDK calls them in all three delivery modes (poll, push and webhook), the author writes this logic once.

What triggers teardown depends on the mode. Push delivers events on a long-lived `events/stream` request, and `on_unsubscribe` fires when that stream closes. Webhook delivery POSTs events to a callback URL, and the hook fires when `events/unsubscribe` is called or the subscription's TTL lapses. Poll has no such signal: a client just stops calling `events/poll`, and the server never sees a goodbye.

To stop resources provisioned for poll from leaking, the SDK treats a poll subscription as a lease. A poll request carrying a lease key for the first time fires `on_subscribe`. Every later poll with that key renews the lease. Once the lease expires unrenewed, `on_unsubscribe` fires.

The key is `(principal-or-null, eventName, canonicalHash(arguments))`, where the principal is the authorized caller. An unauthenticated server has no principal to tell callers apart, so they all share one lease per `(name, arguments)`.